**Q: What HubSpot queries sit behind the Pipeline part of business-pulse, and why not `get_crm_objects`?**

The business-pulse skill in Anthropic's Small Business plugin uses `search_crm_objects` for its Pipeline section, with type=deals for the stage breakdown, because `get_crm_objects` needs explicit IDs. Pipeline by stage groups deals by deal stage and sums the amount. Deals closed this week are those with a closedate in the window and a stage of closed-won. New leads this week are found by filtering on createdate in the window. Stalled or slipped deals are open deals whose closedate is earlier than today. The same search tool also finds deals that have gone cold.